**A teammate wants our agent to display the notes that Claude leaves mid-task. Who are those notes meant for? I don't want raw model musings on screen.**

They're meant for the person watching the agent. On Claude Platform they're called progress updates: short notes that models such as Claude Opus 5.5 and Claude Fable 5.2 write between tool calls, covering what turned up and what happens next. They aren't reasoning. In a login-bug hunt, a note might say that tokens in `auth.py` last an hour and that `session.py` is the next file to check. Put each one in a status line, and a long job no longer looks stalled. To receive the text on the Messages API, set `thinking.display` to `"updates"` and send the `thinking-display-updates-2026-08-18` beta, since that setting is in beta.